Halfway through a role's permission list, Ingrid's parser crashes on a missing key. The backend developer at a shipping insurer had assumed that every entry names an organization ID, as the first one did.

In the Claude API's List RBAC Role Permissions endpoint (available to Claude Enterprise organizations only), each permission's `resource` says what it applies to, and it is a tagged union: its `type` names the kind of resource and determines which identifier fields are present.

- `organization`: `organization_id`, a UUID
- `connector_tool`: `connector_id` and `tool_name`
- `connector_scope`: `connector_id` and `scope`
- `connector`: `connector_id`
- `all_connectors`: no identifier field

Ingrid changes her code to read `resource.type` first and branch on it. An `all_connectors` resource is complete with only its tag:

```json
{ "type": "all_connectors" }
```